**Q: The Entra app is registered. Where do I, as the admin, actually add the local Microsoft 365 connector to Claude Desktop?**

Claude Desktop on 3P gives you two interfaces for this. In the Enterprise Admin Console, go to **Organization settings > Desktop 3P > Connectors** and select **Add** under **Managed MCP servers**. In Claude Desktop's in-app configuration window, open **Connectors** and select **Add server**.

Either way, choose **Microsoft 365** under **Built-in servers**, then enter the Directory (tenant) ID and the Application (client) ID of the Microsoft Entra app that you registered for local mode. Deployment differs: the admin console deploys when you select **Save changes**, while configuration from the in-app window goes out through your device-management tool.